An app studio's release page links to a spec file kept in a Claude project. The link worked on Monday. On Tuesday the file was edited and saved, and now the fetch returns 404, so the page shows "file deleted."

That message is likely wrong. The studio is on Claude Enterprise, and the project is in the new projects experience, where Claude coordinates work in one ongoing conversation (`is_coordinated` is `true`). There, each save gives a file a new ID, and the Claude Compliance API returns 404 for the previous ID. Such a 404 does not mean the file is gone.

The fix is to call List project attachments again, at `GET /v1/compliance/apps/projects/{project_id}/attachments`, and take the current ID from the fresh results before calling Download file content.